Cheap first passes followed by a deeper review is the plan for a screenplay-feedback service: a smaller model skims the script, then Claude Fable 5.1 continues the same thread. The developer wants the reviewer to build on the first model's reasoning.

That depends on preserved thinking, which governs whether a model can use thinking blocks from earlier turns. Claude Fable 5.1 and Claude Mythos 5.1 can't read blocks from Sonnet 5.6, Sonnet 5.5, or Haiku 5.5. They also can't read Fable 5.2, Mythos 5.2, or Opus 5.6. Such blocks are dropped for the request, unbilled and without an error, and the answer comes without that reasoning.

They do read Fable and Mythos 5.1 and 5, Opus 5.5, and Opus 5, along with Opus 4.8, Sonnet 5, Haiku 4.5, and earlier Opus, Sonnet, and Haiku models. A first pass on Claude Opus 5.5 would carry over.